Nobody on the team behind a board-game rules assistant wants to add token-renewal logic to the application. They would like a file that always contains a valid identity token for the Claude API, maintained by something else.

With SPIRE-based Workload Identity Federation, spiffe-helper does that job. It is a sidecar utility, a process running next to the application. It connects to the SPIRE Agent socket, fetches a JWT-SVID (the signed token carrying the workload's SPIFFE ID) for a chosen audience, and writes it to a file. Before the token expires, it fetches another. For Anthropic the audience is always `https://api.anthropic.com`.

The helper runs in daemon mode by default, and `daemon_mode = true` in `helper.conf` makes that explicit. Continuous refetching matters because SPIRE's built-in default JWT-SVID lifetime is 5 minutes.